Two `Param` types and two `Update` types make up one of the beta Claude Tag API's descriptions of how a Bundle credential authenticates. The first pair is `BetaClaudeTagBundleCredentialBearerAuthParam` and `BetaClaudeTagBundleCredentialBasicAuthParam`. The second pair is `BetaClaudeTagBundleCredentialGCPServiceAccountKeyAuthUpdate` and `BetaClaudeTagBundleCredentialOAuth2JWTBearerAuthUpdate`. A value that is any one of these four has the type `BetaClaudeTagBundleCredentialAuthUpdate`.